Treating the lack of an error as proof of correct attribution is a mistake on two cloud platforms that offer Claude. If your code sends a wrong but well-formed end-customer identifier to Amazon Bedrock or Claude Models on Google Cloud (Google managed), a successful response tells you nothing about whether it matches a profile you own. Both platforms do reject a malformed user profile ID with a `400`, Amazon Bedrock on the requests able to carry one.